Priya is setting up Claude Code for her data engineering team and sees four ways to run a job with many steps. She wants the order of steps fixed ahead of time and not reconsidered after every reply.

The question to ask is who holds the plan. Subagents, skills, agent teams and dynamic workflows can all run a multi-step task, but a different party chooses the next step in each:

- With subagents, Claude decides what runs next, turn by turn.
- With skills, Claude decides by following the prompt.
- With agent teams, the lead agent decides, turn by turn.
- With a workflow, the script decides.

Priya should pick a workflow, a JavaScript script that Claude writes and a runtime executes, because it moves the plan into code. Workflows are available on all paid plans, and Pro users enable them in `/config`.